The `root-cause-capa` skill in the Claude for Manufacturing plugin runs on exports alone, and scheduled files of sensor and inspection data are its designed path. A missing historian export, the file of sensor history, is described as very common because most assets are not instrumented. In that case the skill proceeds on inspection, production and maintenance evidence and says that sensor data was unavailable. When inspection measurements are missing, it runs no SPC (statistical process control) drift check and reasons from the condition as described.